**What a Claude Code subagent starts with**

A subagent is spawned on demand, by you or by Claude, for a task in Claude Code. Unless it is a fork, which inherits the parent's conversation, it begins with fresh, isolated context that includes its own system prompt, the full content of skills in its `skills:` field, CLAUDE.md and git status, and whatever the lead agent passes in the prompt. Two exceptions apply. The built-in Explore and Plan agents start with neither CLAUDE.md nor git status, and an agent whose definition sets `omitClaudeMd` starts without the user, project, and local CLAUDE.md files.